**Q: Why does the Claude MCP tunnels quickstart make me generate two certificates instead of a single self-signed one, and how do they differ?**

The tunnel's proxy terminates inner TLS with a certificate signed by a CA that you control, so you need the CA plus the certificate it signs. OpenSSL creates both with RSA 2048 keys:

- **CA:** `data/ca.crt` with key `data/ca.key`, subject `/CN=mcp-tunnel-ca`, valid for 3650 days.
- **Server certificate:** `data/tls.crt` with key `data/tls.key`, signed by that CA, valid for 90 days.

The proxy uses the 90-day server certificate to terminate inner TLS. The CA certificate is the one you add to the tunnel in the Claude Console. MCP tunnels on Claude Platform are a research preview feature, and this quickstart targets local testing.